The `ip-clause-review` skill in Anthropic's claude-for-legal `ip-legal` plugin includes a moral rights waiver among the items of its assignment gap check. It notes that EU member states, Canada and many other jurisdictions recognize moral rights, whereas the US recognizes a narrow version for visual art. The skill therefore treats a waiver or non-assertion covenant as mattering when the agreement is governed by a moral-rights jurisdiction or has counterparties in one.